`max_iterations` caps the number of iterations in a Claude Managed Agents outcome, the mode in which a harness grades each iteration against a rubric and the agent revises. It belongs to the `user.define_outcome` event and may be left out. Omitting it gives the default of 3; the highest allowed value is 20. This Python event dictionary sets it to 5.

```python
{
    "type": "user.define_outcome",
    "description": "Write a competitor-pricing report as report.md",
    "rubric": {"type": "text", "content": "- Every claim cites a source URL"},
    "max_iterations": 5,  # optional; default 3, max 20
}
```